How many user profiles, the records that attribute Claude API requests to end customers, does a platform have to create? For a platform offering its customers zero data retention on certain models, or offering them Enterprise Frontier Safeguards, the number depends on how each offering is classified. Such a platform should therefore classify every offering before it does the rest of its user profile setup.